Picking up a Claude Managed Agents (beta) session after a dropped connection means recovering missed events without processing any of them twice. A Rust client does this by remembering the IDs of the events it has handled. After the drop it reopens the live stream, pages through the history to find what it missed, and ignores IDs it has on record. This sequence is called a lossless stream reconnect, and it relies on two calls.

```rust
let events = client.beta().sessions().events();
let mut stream = events.stream(&session.id).await?;
let history = events.list(&session.id).auto_pager();
```